**Design note: changing a Go tool runner while it works**

Our Go service uses the Claude API through the SDK's beta tool runner, which executes tool calls and continues the conversation automatically. A task starts with search tools, later needs editing tools, and builds up a long history. This note records which runner features cover those needs.

*Seeing each step.* `RunToCompletion()` is meant for simple one-shot usage, so we step the runner. Both `NextMessage()` and the `All()` iterator let us read every message in order to inspect or validate it. Between steps, the runner's public `Params` field lets us adjust the next request.

*Changing the tool set.* `AddTools(tool)` makes a tool available mid-run and `RemoveTools(tool)` withdraws one. Both depend on `anthropic.AnthropicBetaInlineTools2026_09_15` being listed in `Betas`. In this line, `runner` is the tool runner and `editTool` is one of its tools:

```go
runner.AddTools(editTool)
```

*Shrinking the history.* Compaction replaces the conversation history with a summary. The runner exposes it as one call:

```go
runner.CompactBeforeNextTurn(anthropic.BetaCompactionConfigUnionParam{})
```

Compaction has its own beta value, `anthropic.AnthropicBetaCompact2026_09_04`, which also goes in `Betas`. Because the service uses both features, it lists both values.

*Limit on the design.* Every tool in this service must be non-async, since the Go tool runner has no support for async tools. Should we adopt one, that part moves to a manual loop written to the async-tools pattern, which is distinct from the standard manual tool loop.